**Why a trained model is not a database of its training text**

A large language model does not have access to the data it was trained on once training is finished, Anthropic says, and it does not draw from that original data. Nor does it store text the way a database would or merely assemble a "collage" or "mash-up" of existing works. What such a model does is identify general patterns in text in order to help people create new content. Those patterns are learned from text, images and multimedia during training, which is how Anthropic describes the making of models such as Claude.